Fewer clarifying questions about ambiguous requests can be the price of fewer permission questions. A developer who notices that Claude Fable 5.1 proceeds on unclear instructions without asking should consider whether the system prompt includes Anthropic's autonomy block, the text telling the model that the user is not watching and cannot answer mid-task. That block can lower the model's tendency to ask about ambiguity. The recommended response is to evaluate the trade-off by trying the block on the tasks that the application really handles.